To see which permissions were taken off an RBAC (role-based access control) custom role, query the Claude Compliance API at `GET /v1/compliance/activities` and look for entries that name a role, an action and a resource. The role appears in `role_id`, the action that was permitted in `action`, and the resource in `resource_id` along with `resource_type`, the kind of resource the permission covered. These entries have the type `rbac_role_permission_removed`. Read them with care, because the feed writes one for each removal requested, even when the role did not have that permission.